**Who downloads and syncs memory stores in a self-hosted sandbox?**

Before an agent can work on a memory store's files, something has to copy the store into the sandbox, and something has to send the agent's edits back afterward. In Claude Managed Agents (beta on the Claude API), the environment type decides who handles both tasks. Cloud sessions rely on Anthropic's infrastructure. Sessions on a self-hosted environment depend on software that you run yourself, and that component is called the worker.